A lead-research startup keeps 400 agent sessions running and wrote a watchdog script that checks on each one every 15 seconds. That comes to 1,600 lookups a minute, and the script has begun hitting limit errors.

Those sessions live on Claude Managed Agents, where read endpoints, such as retrieve, list, and stream, are limited to 1,200 requests per minute for each organization. The limit is separate from the Messages API rate limits, so low Messages API traffic leaves it unchanged.

Checking every 30 seconds cuts the watchdog to 800 requests per minute, leaving 400 for other reads. Because the limit is per organization, list calls and streams from the startup's other services have to fit inside the same 1,200. Create endpoints have a different limit, 300 requests per minute.